# Design note: which organization is in play during Claude Tag setup

Claude Tag pairs a Slack workspace with a Claude organization, and several setup errors come down to which account or organization is involved.

**The account running setup.** If `claude.ai/admin-settings/claude-tag` displays **Set up Claude Tag** with the buttons **View setup guide** and **Go to chat**, the signed-in account lacks the ability to run setup. Personal Free, Pro, Max, and Ultra accounts need to start a Team or Enterprise plan first, and in a Team or Enterprise organization the job goes to an Owner. A workspace switcher on that page signals membership in another Team or Enterprise organization, so switch to it and try again.

**The workspace's pairing.** The link is made with a pairing code, obtained from `@Claude connect` and pasted into the console. Each code is good for one use within 15 minutes, and "Claim code is invalid, expired, or already used" is fixed by requesting another and pasting it immediately. "Already connected to a different organization" has a separate cause: another Claude organization, frequently a trial org, holds the pairing for that workspace.

**The individual's Claude account.** Selecting **Connect Claude account** succeeds only with an account from the paired organization. With an account from elsewhere, the browser page refuses the connection and Claude sends the DM "This workspace is connected to a different Claude organization". Connect an account that belongs to the organization the workspace is paired with. If the browser is signed in to another Claude account, sign out at claude.ai before trying.